The rules on how Claude identity verification data is used, and how long it is retained, are set by one party, known as the data controller. That party is Anthropic. Fraud prevention partners that handle the data work under contractual limits, which require industry-standard security controls and confine their use of it to providing and supporting verification and fraud prevention.